Tens of millions of users a month is the scale that a Code w/ Claude 2026 session description gives for one platform that leverages Claude. The description calls that platform both conversational and "fully agentic." The product in question is Canva AI, whose architecture Danny Wu, Head of AI Products, walks through in the session.